**My Claude API file metadata request came back as a 400 and I'd love to know the exact reason. Where in the response do I look?**

Check the response body at `error.details.error_code`. For the Get File Metadata endpoint (`GET /v1/files/{file_id}`, in the beta files part of the Claude API reference), that nested field carries the specific error code, for example `cmek_key_disabled` or `organization_on_hold`. The path goes through the `error` object, then `details`, then `error_code`.

The other two codes listed for this endpoint, `claude_code_key_creator_not_member` and `cmek_key_network_blocked`, show up in the same place. Since all four share HTTP status 400, this field is what distinguishes them. The endpoint can return the Claude API's general HTTP errors as well.